**`docker compose logs` for a compromised MCP tunnel**

`docker compose logs --timestamps` saves the logs of a Claude Enterprise MCP tunnel stack on Docker Compose during a compromise response. Run it in the install's deployment directory:

```bash
(umask 077; docker compose logs --timestamps > ~/tunnel-logs.txt)
```

If `docker compose ls -a` shows other projects from the deployment directory, repeat the command for each one, placing `-p <name>` before `logs` and writing to another file name.